**`apiKey` plus `putHeader` in Java, or just one?**

*New to the Anthropic Java SDK. Our proxy reads `X-Api-Key`. Do I call `apiKey` on the builder and also add the header myself?*

Use only the header. In the Java SDK release for API version `2026-10-21`, `apiKey` on the `AnthropicOkHttpClient` builder sends the key as `Authorization: Bearer <key>`, which a proxy looking for `X-Api-Key` won't pick up. Call `putHeader` instead of `apiKey`:

```java
AnthropicClient client = AnthropicOkHttpClient.builder()
    .putHeader("X-Api-Key", apiKey)
    .build();
```

The Claude API takes a key in either header, so requests built this way remain valid. If the proxy can be changed to read `Authorization`, you can use `apiKey` as normal.